**Required beta headers for MCP tunnels, by API**

The required beta headers of MCP tunnels on Claude Platform are assigned per API, and only the Messages API has an entry: `mcp-client-2026-11-21`, `mcp-client-2026-09-15` or `mcp-client-2025-11-20`. Claude Managed Agents also supports the tunnels, which connect a workspace to private Model Context Protocol (MCP) servers, yet no header is listed for it among the tunnel requirements. Both APIs offer the feature in research preview.